Watching logs during an on-call shift, Kenji notices that the agent's worker drops its connection shortly after each sandbox comes up, and he considers filing a bug about flaky networking.

In the `openshell/` demo of anthropics/claude-quickstarts, this is expected. NVIDIA OpenShell closes a sandbox's open connections whenever it loads a policy. It does that once about 10s after every start, and again right after `openshell policy update`. The worker log shows `stream disconnected; reconnecting`, and `openshell logs` shows:

```
DENIED api.anthropic.com:443 [reason:L7 tunnel closed before inspection because policy changed ...]
```

The worker, the `ant beta:worker run` process inside the sandbox, reconnects its event stream and picks up any tool call that it missed. When the message appears at one of those two moments, Kenji has nothing to fix.